`@anthropic-ai/sdk` (TypeScript, 1.2.0 or later) mixes two naming styles in its helper for message threads, the Claude Messages API beta that holds a conversation on the server for a short time. In the object passed to `client.beta.messages.thread({...})`, API fields like `max_tokens` and `cache_control` stay in snake_case. The helper's own option, `unsupportedRequestBehavior`, is camelCase. Turns go out through `await thread.send(...)`.

```typescript
import Anthropic from "@anthropic-ai/sdk";

const client = new Anthropic();

const thread = client.beta.messages.thread({
  model: "claude-opus-5-6",
  max_tokens: 16000,
  cache_control: { type: "ephemeral" },
  system: "You help visitors at a city library.",
  unsupportedRequestBehavior: "continue_unthreaded",
});

await thread.send({ role: "user", content: "Hello, I want to renew a book." });
```